**Searching for `you:` to move between Claude Code turns**

When a jump-to-previous-prompt key isn't an option, you can still step through a Claude Code conversation by searching the scrollback. Screen reader mode starts every message you send with the `you:` label, so each match is one of your messages. This is the approach for WezTerm, where Claude Code emits no OSC 133 markers (the shell-integration markers placed at turn boundaries), and for macOS Terminal, which ignores them.